Where do you work when an MCP tunnel in Claude Enterprise has to adopt the new certificate authority (CA) that setup added? With Helm, you work in the cluster, and Argo CD or `kubectl apply` deployments follow the Helm instructions. With Docker Compose, you work on the first host rather than on an added host. In both places, the tool that the switch requires is OpenSSL 3. On a research preview tunnel, these instructions cover release 3.0.0 and later only.